**I'm naming types in my client for the group endpoints of the Claude Compliance API. What does the API reference call the objects that come back?**

The Groups part of the Claude Compliance API reference defines two response objects. One is `GroupRetrieveResponse`, listed under the heading Group Retrieve Response, and the other is `GroupListResponse`, listed under Group List Response. Both are declared as `object`, and both carry exactly the same one-line description: "Group information for compliance responses." The description therefore doesn't tell them apart; their names do. They are documented alongside the group endpoints, which include List Compliance Groups (`GET /v1/compliance/groups`) and Get Compliance Group (`GET /v1/compliance/groups/{group_id}`).